**`version` in a Claude Code `npm` plugin source**

The `version` field chooses which release of an npm package Claude Code fetches for a plugin listed in a marketplace's `marketplace.json`. It accepts a version, a semver range such as `^2.0.0`, or a dist-tag. The field is used only when `package` is a package name with no version appended, such as `@<SCOPE>/<NAME>` rather than `@<SCOPE>/<NAME>@2.0.0`. If `version` is omitted, Claude Code fetches `latest`.